# Design note: what a Claude Desktop SSH session does not take from `~/.ssh/config`

Claude Desktop applies the host's entry in the user's `~/.ssh/config` when it opens an SSH remote session, yet the entry doesn't control everything.

**The destination.** When the device's OpenSSH client connects, `ssh` reads the entry directly, and settings such as `ProxyJump`, certificate host keys and GSSAPI authentication apply. The app nevertheless connects only to the resolved hostname that passed the `sshHostAllowlist` setting.

**The session's connection.** Whether the OpenSSH client or the app's built-in client makes it, the connection that carries the session keeps three groups of settings off, regardless of the entry:

| Group | Settings |
| - | - |
| Forwarding | `ForwardAgent`, `ForwardX11`, `Tunnel`, `LocalForward`, `RemoteForward`, `DynamicForward` |
| Kerberos delegation | `GSSAPIDelegateCredentials` |
| Commands | `RemoteCommand`, `LocalCommand` |

An entry that says `GSSAPIDelegateCredentials yes` therefore doesn't pass the user's Kerberos ticket to the host over this connection.

**The jump host.** A host named in `ProxyJump` is reached by a separate `ssh` process. That process applies the jump host's own entry, so review that entry separately.

**The terminal.** A session's terminal starts its own `ssh` in two situations: when it can't use the session's connection, and whenever the built-in client makes the connection. What that `ssh` does depends on the app version:

- In Claude Desktop 4.16336.0 or later, it leaves every setting in the table off.
- In earlier versions, it applies the entry's forwarding, Kerberos delegation and `LocalCommand` settings. On those versions, `ForwardAgent yes` forwards the user's SSH agent to the host.